Because web fetch is not metered in Claude Managed Agents, the usage counter for it currently stays at 0 no matter what a session does, and it exists for information only. Web searches have a separate counter alongside it. Code that reports server-side tool activity for a session reads the search count from `web_search_requests`, treats `web_fetch_requests` as uninformative for now, and finds both in the `server_tool_use` portion of the `session.usage` event.